An intern at a weather-alert app spots a string with a date in it, `managed-agents-2026-04-01`, in the client code and proposes deleting it as a leftover version tag. Nobody on the call can say offhand what it's for.

The string is a beta header value, and it should stay. On Claude Platform, beta headers are the way a developer gets access to experimental features and new model capabilities before those become part of the standard API. This particular value is required for dynamic workflows in Claude Managed Agents, a beta feature that lets an agent write a program to run many agents and combine what they return. The app relies on that feature to review its alert templates in bulk. A short code comment, such as "beta header required for dynamic workflows," would tell the next reader why the value is there.